Maintenance manuals arrive daily at an aircraft-parts distributor, and a developer there has a Go program that shells out to a command-line HTTP tool to push each document to Anthropic's API. Parsing the tool's output is fragile, and she wants a native call.

In the Anthropic Go SDK (anthropic-sdk-go), the method is `client.Files.Upload`. The name differs from the create methods on `client.Messages` and `client.Skills`, which are called `New`. `Upload` takes a `context.Context` and an `anthropic.FileUploadParams` value, sends POST /v1/files, and returns `(*anthropic.FileMetadata, error)`. The successful result is the file's metadata record, the same type that `client.Files.GetMetadata` returns.

```go
var params anthropic.FileUploadParams
// fill in params with the file to upload

meta, err := client.Files.Upload(ctx, params)
if err != nil {
	return err
}
// meta is *anthropic.FileMetadata
```